Compared with `roles/claude.user`, the predefined IAM role `roles/claude.admin` adds one group of permissions on Claude Models on Google Cloud (Anthropic managed): those checked on your Anthropic organization. `externalKeys.*` and `usageAnalytics.list` are two examples from that group. The role's display name is Claude Admin, and it keeps every permission that the User role has.